The Claude Cookbook (https://platform.claude.com/cookbook) holds detailed implementations of common use cases for the legacy Usage and Cost API, which serves Claude Console organizations. Five use cases are typical. Daily usage reports follow trends in token consumption. Cost attribution allocates expenses by workspace for chargebacks. Cache efficiency work measures and optimizes prompt caching. Budget monitoring raises alerts at spending thresholds. CSV export produces reports for finance teams.